League's prompt-rewriting project, which built a system that automatically rewrites the prompts of poorly scoring AI agents, had two phases, according to CEO Dan Galperin. It began with an exploratory session with Fable running parallel agents to work out what to build, and that session produced the biggest transcript anyone at League has on disk. The implementation was then deliberately split into eight stacked pull requests so that each layer could be reviewed on its own. All eight merged, totaling roughly 48,000 lines across 271 files.